The LlamaParse plugin for Claude includes eight tools that concern indexes: `createIndex`, `syncIndex`, `getIndexStatus`, `listIndexes`, `findFilesInIndex`, `grepFileFromIndex`, `readFileFromIndex`, and `retrieveFromIndex`. The plugin's listing in the Claude marketplace says that LlamaParse can index documents and search across them with filesystem-style tools. Using the plugin requires a LlamaParse account.